One user writes "analyze this CSV"; another writes "my boss wants a chart from this data file" and never names the domain. Some requests are formal, while others are casual, abbreviated or full of typos. A message may be a single terse line or a long one with backstory, column names and file paths, and the task may involve few or many steps and decision points. To check that an Agent Skill's `description` covers the skill's full scope, its should-trigger eval queries (prompts labeled as ones that ought to activate the skill) vary on all four: explicitness, phrasing, detail and complexity.